**System-prompt append as an eval wiring**

Appending a skill or instruction file directly into the system prompt is one way to deliver it to the model during an eval of a Claude app. This wiring isolates a single question: is the content good? It does not test whether the model would find the file through the app's own mechanism. In `/claude-api hillclimb`, it is the setup to choose when only content quality is being measured, and the eval runner must be built to match.